**Q: I imported something from `src/lib/` into a file in `src/internal/` of anthropic-sdk-typescript, and now the platform packages won't build. Is that import the cause?**

Yes, that import breaks a rule of the repository. Every `packages/*/src/internal` is a symlink to `src/internal`, so the platform packages share that code. As a result, code in `src/internal/` can't import from `src/resources/` or `src/lib/`, and the platform packages fail to build if it does.

Some hand-written building blocks already exist inside the shared directory. The hand-written primitives in `src/internal/utils/` are `backoff`, `async-queue`, `promise` and `abort`.